A report filtered to a list of API key IDs leaves out Claude usage that never had a key, such as Claude Code usage after a sign-in without an API key. The beta Usage and Cost Analytics API gives such usage `api_key_id: null`, so no key ID can match it. To bring it into the filtered result, append one more filter entry and leave its value blank: `api_key_ids[]=`.